`refusal` and `model_context_window_exceeded` are two stop reasons, the values that report why a response ended, that Messages API code must handle when it moves from Claude Opus 4.1 or earlier to Claude Fable 5.2. The same migration affects tool calls. If code compares a tool call's string parameters by exact match, it should allow for trailing newlines in those strings.